After an acquisition, an event-planning software group has three engineering units on three Claude plans: one on Enterprise, one on Team, and a few contractors on Pro. The operations developer needs Claude Code usage for all of them and finds none of it in the Claude Code Analytics API, which omits subscription-plan usage.

Three options track that activity, and the plan decides which apply:

* The **Claude Enterprise Analytics API** reports Claude Code activity for Claude Enterprise organizations and isn't offered on other plans. It uses an Analytics API key rather than an Admin API key.
* The **Analytics dashboard in claude.ai** is available on Team and Enterprise.
* **OpenTelemetry export** works on any plan.

The Enterprise unit can use all three, the Team unit the last two, and the Pro contractors OpenTelemetry export.